Two variables named `channel_id` coexist in a car-rental company's automation code, one starting with `C05` and one with `slch_`. The developer who inherited the project can't tell which belongs in which call.

Objects in the Claude Tag API (beta, Claude Enterprise only), which configures Claude as a Slack teammate, carry two kinds of identifier:

```json
{
  "type": "slack_channel",
  "id": "slch_011CZkZmRt4vNq8sHbYw2KdX",
  "slack": {"workspace_id": "T01ABCD2EFG", "channel_id": "C05HJKL6MNP"}
}
```

The top-level `id` is the API's own, shown as `slch_...` on a `slack_channel` and `slws_...` on a `slack_workspace`. Slack's IDs are nested under `slack`.

Setting up a channel takes Slack's `workspace_id` and `channel_id`. Changing that channel's Claude Tag settings later takes the API's `id`, not Slack's. Renaming the variables to reflect their origin clears up the code.